A backend developer at a clinical software vendor wants to see how much she has been using Claude Code, but the usage analytics her manager mentioned are nowhere to be found. Her organization has a HIPAA-ready Claude Enterprise plan with the HIPAA configuration applied to Claude Code (local mode) and Claude Cowork (local mode).

Claude Code usage analytics is not available while that configuration is applied. The usage reports in the terminal still work, and she can run any of these three commands in Claude Code:

```
/usage
/stats
/insights
```

All three terminal reports are available under the HIPAA configuration, and they are covered under Anthropic's Business Associate Agreement (BAA).